**One call writes, another call reviews**

Marta translates product descriptions for an online kitchenware shop. Her routine is to ask Claude for a draft, paste that draft into a second conversation for criticism, and carry the criticism back by hand until the text reads well. She wants a script to do the shuttling.

Her routine matches the evaluator-optimizer workflow, an agent pattern in the Claude Cookbook published on December 19, 2024. One large language model (LLM) call generates a response. A second LLM call evaluates that response and gives feedback. The two steps repeat in a loop, so each new draft builds on the critique.

The recipe's Python code splits the work into `generate`, `evaluate` and `loop` functions. With the recipe's code in place, Marta writes a task and two prompts, then starts the cycle:

```python
loop(task, evaluator_prompt, generator_prompt)
```